To spare plant staff from answering questions their own paperwork already settles, Claude is told to read the documents first and then present each answered question as *confirm or correct*, citing the file by name. It is also told to explain the purpose of a step before putting any question from it. The Claude for Manufacturing plugin's `onboarding` skill sums up this approach in the rule "Hand-hold, don't interrogate."